**Billing question for a multi-turn app on the Claude API: do I pay for the same thinking again on each turn, and at which rate?**

Thinking tokens are billed as output tokens once, at the time Claude generates them. What happens afterward depends on whether the model keeps thinking blocks from previous assistant turns.

On models that keep them, such as Claude Opus 4.5, Claude Sonnet 4.6, and Claude Haiku 5.5, the kept blocks become part of later requests' input. There they are billed as input tokens, like the rest of the conversation history. On models that strip them, such as Claude Haiku 4.5, the blocks are not carried forward as input tokens for subsequent turns.